Ninety-nine percent of Zoom OAuth issues trace back to a misread token lifecycle, by the estimate of one reference guide. Developers overlook that tokens expire after 1 hour in every flow, that a rotated refresh token has to be saved in place of the previous one, and that a revocation invalidates all tokens. The 99% figure is the claim of the zoom-oauth skill in the partner-built Zoom plugin, found in the anthropics/knowledge-work-plugins GitHub repository, which covers the topic in `concepts/token-lifecycle.md`.